The channel's page under **Claude's access > Channels** is the place to review what Claude Tag exposes in a Slack Connect channel, a channel your Slack workspace shares with another company. Treat the channel's instructions, its notes, and the connectors and repositories Claude has there as available to that company. Before turning Claude on in such a channel, or sharing a channel where it's already on, open the page, check its bundles, and remove the channel from any bundle you don't want used there. Check the channel's memory files as well.